When a reply from their agent stops mid-turn, the engineers behind a hotel-booking backend submit whatever code exists so far, assuming the work is usually finished by then. Anthropic's measurements on the Claude API suggest it usually is not.

The cutoff comes from the output cap, the limit on tokens in one turn. In Anthropic's internal benchmark of about 130 repository tasks, with a plain API agent loop and one attempt per task, attempts that a 16,384-token cap ended rarely still passed:

- Claude Opus 5.5: 1 of 66
- Claude Fable 5.1: 9 of 117
- Claude Fable 5.2: 20 of 226

For all three models, more than nine in ten such attempts failed. The team should treat a capped attempt as a probable failure rather than a finished patch, and test a higher cap such as 64,000 tokens, at which no Claude Opus 5.5 attempt was cut off.